On a collaborative whiteboard project, reviewer reports arrive in a different shape each time, and the test-writing helper once "fixed" application code unasked. Each specialist in a Claude Managed Agents (beta) multiagent session has its own `system` prompt, and that prompt should narrow the scope and fix the report format. These two prompts go to `client.beta.agents.create` in Python, the first for a reviewer and the second for a test writer:

```python
system="Review only the files you are pointed at. Report each finding as file:line, the interleaving that triggers it, and a suggested fix; say plainly if you found none."

system="Write focused tests for the behavior you are given, run them with the command you are given, and report pass/fail, the relevant output, and the paths of files you added. Do not edit non-test code; if the code under test looks wrong, report that instead."
```

Both prompts state a boundary and list the report's contents.